The closing note of the cold-start-interview skill in Anthropic's corporate-legal plugin (claude-for-legal repository) lists three ways to change a practice profile, the config file that setup produces. A user can say something like "update my playbook to prefer X" or "change my escalation threshold to Y", and the relevant skill writes the change. A user can also re-interview a single part with this command:

```
/corporate-legal:cold-start-interview --redo <section>
```

The third option is to open the config file and edit it directly.